**My web framework answers with a 301 when the trailing slash is missing. Could that hurt the organization webhook I registered with Anthropic?**

Yes. Any redirect (`3xx`) makes Anthropic disable an organization webhook endpoint, a beta feature of the Claude API. Two other triggers do the same: a URL that resolves to a non-public IP address, and deliveries that keep failing.

Register the exact URL that responds without redirecting. If the endpoint is already disabled, fix the cause and re-enable it with an update request to `POST /v1/organizations/webhooks/{webhook_endpoint_id}`:

```json
{"state": "enabled"}
```

Re-enabling doesn't bring anything back. Anthropic skips events while an endpoint is disabled and never sends them later, so check the affected resources yourself once it's on again.